# Troubleshooting Claude Tag bug work in Slack

These entries are for engineering teams that use Claude Tag to turn Slack bug reports into draft pull requests.

## You aren't sure Claude can reach the repository

List the channel's connections by asking in that channel:

```text
@Claude what can you access from this channel?
```

Look for a code connection such as GitHub, which bug fixing requires. An admin can add it if it isn't there.

## You need to fork a thread and want to check the requirements

The `!fork` command carries a bug thread to another channel, typically from a general one to the channel of the team that owns the code. Verify that both channels are public, that you are in the target channel, and that Claude is in it too. Then include the fix prompt in the fork message:

```text
@Claude !fork #data-platform in acme/data-pipeline, reproduce the bug described in the linked thread, fix it, and open a draft PR. Done means CI is green and the PR links back here.
```

## You can't find the pull request under your own GitHub name

Claude opens pull requests under its own identity. Look in the review queue for one authored by the Claude GitHub App. It links back to the originating Slack thread.

## You are looking for progress or results

Check the thread where the prompt was pasted. Claude works in an isolated workspace, but it posts updates in that thread, and the result lands there too, for example a draft pull request or a root-cause writeup.